# Questions and Answers: Notion in Claude Tag Channels

**What does connecting Notion to Claude Tag give a team?**
Claude gains the ability to read and search the team's Notion workspace, and it can base its answers on what it finds. The capability is available in any channel where the Notion connector is on.

**I have a personal connector on claude.ai. Is this the same thing?**
No. The Claude Tag Notion connector is not a member's personal claude.ai connector. It is a separate connection.

**Is it an MCP server?**
It is not. MCP (Model Context Protocol) servers are a different kind of connection. This connector makes calls to Notion's HTTP API.

**How does the Notion credential get attached to those calls?**
The Agent Proxy does that job. It injects the credential at the network boundary, outside the sandbox.

**The connector was just added. Do I need to do anything to use it?**
That depends on the thread. A new thread picks up the connector on its own. If you are continuing a thread that already exists, ask Claude to use the service by name, as in:

```text
@Claude check Notion for the meeting notes on this topic.
```

**Which should I choose, a new thread or the current one?**
Either can work in a channel where the connector is on. Starting a new thread requires no special wording, while staying in the current thread requires that you mention Notion explicitly.